Code written by a farm-irrigation agent calls a weather service's HTTP API directly, and no MCP server is involved. The developer's stopgap is pasting the API key into the system prompt.

Vaults in Claude Managed Agents cover this case. Besides MCP credentials, a vault holds `environment_variable` credentials meant for non-MCP services: CLIs, SDKs and direct API calls. Create the credential with `client.beta.vaults.credentials.create` and attach the vault to the session through `vault_ids`.

The real key is substituted at egress, as the request leaves the sandbox (the container where the agent's tools execute). Inside the sandbox, the agent's code sees only a placeholder. There is one limit to that: if the weather service sends the secret back in a response, the sandbox does see it.